An agent needs a single governed way to reach systems, along with something that decides whether each call goes to production or to a frozen copy of real data. Anthropic assigns that job to an MCP gateway. Running the agent at scale, in the same way during evals as in production, is a separate job that falls to the agent runtime. Both belong to the production-ready stack described in "Don't let infrastructure slow down your agent build."